**The `@Claude connect` message**

`@Claude connect` is the Slack message that requests a pairing code for Claude Tag. First, a Slack workspace admin adds the Claude app from the Slack Marketplace. Then, in a channel that has no guests and belongs only to this workspace, you invite Claude:

```
/invite @Claude
```

Next, send this as a new message with no other text:

```
@Claude connect
```

Claude replies with a one-time pairing code that only you can see. Avoid guest channels, because Claude Tag can decline to reply in them.